**Three places in a Claude Code plugin to check for user config references**

Shell-form commands, plugin monitor commands, and an MCP server's `headersHelper` share a restriction in Claude Code plugins. Claude Code reports a plugin error when any of them references `${user_config.*}`. The wording shows where to look. A monitor produces `Monitor "<name>" from plugin <plugin> references ${user_config.*} in its command`, and an MCP server produces `headersHelper for MCP server '<name>' references ${user_config.*}`. The remaining case reads `references ${user_config.*} in a shell-form command`.